**Product Signals in Common Room Account Research**

The Common Room plugin is a partner-built plugin in Anthropic's knowledge-work-plugins repository on GitHub. It connects Claude to Common Room's MCP server, and one of its ten skills is account-research. That skill carries a reference file, `signals-guide.md`, titled "Common Room Signal Types — Interpretation Guide", which pairs each kind of account activity, or signal, with what it means. The guide uses four categories: product signals (1st-party), community signals (2nd-party), intent signals (3rd-party) and relationship signals.

Product signals describe how an account is using the product. Two of them point toward growth. When active seats are increasing, the guide sees expansion within the account and an opportunity for outreach. When users adopt new features, it sees product engagement deepening, which makes a good basis for an expansion conversation.

Login frequency is read in both directions. A spike shows increased engagement, and the suggested response is to follow up to understand why it happened. A drop indicates a risk of disengagement or churn, meaning loss of the customer, and the guide says that proactive outreach is needed.

Trials produce two further signals. A trial that has started marks an active evaluation, which the guide calls time-sensitive and says to prioritize. A trial nearing expiry means that a decision point is approaching, and the guide asks for immediate action.

The last product signal is the opening of support tickets. The guide interprets tickets as potential friction and advises checking them for patterns.